**How to get one month's cost per tag value with the Python SDK**

This procedure uses the Usage and Cost Analytics API to total Claude Enterprise cost by tag across claude.ai projects, chats and sessions. It relies on chat and session tags, the labels that members put on work outside projects. Such reports are a beta feature for eligible Claude Enterprise organizations (beta header `analytics-usage-cost-2026-08-24`).

1. Complete the prerequisites that a report by project tag has: access, a tag key and an Analytics API key. You don't need any tagged projects.
2. Set the `ANTHROPIC_API_KEY` environment variable to the Analytics API key.
3. Group by `tags.claude_apps[cost_code]`. Swap `cost_code` for your own tag key in every place it occurs, and leave `claude_apps` unchanged.
4. Run the request. This one covers December 2026:

```python
client = anthropic.Anthropic()

rows = client.beta.organization.analytics.cost.list(
    starting_at="2026-12-01T00:00:00Z",
    ending_at="2027-01-01T00:00:00Z",
    group_by=["tags.claude_apps[cost_code]"],
    limit=1000,
)

for row in rows:
    tags = row.group.tags or {}
    cost_code = tags.get("claude_apps", {}).get("cost_code")
    print(f"{cost_code}: {row.cost.amount} cents")
```

5. Read the results. Every tag value that has usage or cost gets its own row, and one more row collects usage that has no value. The value sits in the row's `group`:

```json
{ "tags": { "claude_apps": { "cost_code": "CC-4410" } } }
```

The figure in `row.cost.amount` is expressed in cents, so convert it before putting dollars on an internal invoice.